**Q: MCP App UI without a bundler: possible?**

Yes. The HTML of an MCP App can load `App`, the MCP Apps SDK's browser client that talks to the host from inside the frame, as a prebuilt bundle from a CDN. The JavaScript MCP Apps quickstart does it in a module script:

```html
<script type="module">
  import { App } from "https://unpkg.com/@modelcontextprotocol/ext-apps@1.7.5/dist/src/app-with-deps.js";
  const app = new App({ name: "Dice View", version: "1.0.0" });
</script>
```

The version in the URL must match your installed `@modelcontextprotocol/ext-apps` version, so update the URL whenever you change the package. The resource also needs `_meta: { ui: { csp: { resourceDomains: ['https://unpkg.com'] } } }`, or the sandbox blocks the import. For production, serve the client script from your own origin or bundle it into the HTML, and list only that origin in `resourceDomains`.